Certificate trouble while installing or signing in to Claude Code falls into three groups. Blocked revocation checks have to be worked around, and they surface as `CRYPT_E_REVOCATION_OFFLINE` or `CRYPT_E_NO_REVOCATION_CHECK`. Corporate CA (certificate authority) certificates need configuring when the message is `unable to get local issuer certificate`. An update of the CA certificates is the fix for `SSL/TLS secure channel` or `TLS connect error`.